A wedding-seating planner uses the Claude API, and its developer is listing models for a cost-cutting test. He wonders whether the most capable model available, one level above his usual top choice, belongs among the money-saving candidates.

In a model × effort cost search, rows are model tiers and columns are effort notches. The frontier tier above the default top row, where one exists, sits outside this grid as an extension. It serves as a quality probe rather than a cost candidate, because it has repeatedly priced above the top row's medium-effort cell. In one measured migration it cost about 7× the eventual winner.

Whether that holds for the seating planner is decided per workload by a cost-plausibility screen, which projects the tier's low-effort cost from its token prices and low-effort usage. The screen is one-sided: when in doubt, the tier stays in the grid.